Auto-pagination is built into the page object that `client.models.list()` returns from the Claude Models API: iterating over it moves through the pages of results automatically. The Anthropic Python SDK and the Anthropic TypeScript SDK both behave this way. In Python the loop goes directly over the returned object, and its `.data` attribute should not be used.

```python
for m in client.models.list():   # client: Python SDK client
    print(m.id, m.max_tokens)
```